**Code review: is `model = event.message.model` enough for attribution in our streaming client?**

*We use the Python SDK with `fallbacks="default"` and set the variable once.*

That line gives you an initial value only. Server-side fallback, the Claude API beta (`server-side-fallback-2026-07-01`) that retries a refused request on another model, can switch models after `message_start` has gone by. Each switch arrives as a `fallback` content block, and you overwrite your variable with that block's `to.model` every time one appears:

```python
model = None
for event in stream:
    if event.type == "message_start":
        model = event.message.model
    elif event.type == "content_block_start":
        if event.content_block.type == "fallback":
            model = event.content_block.to.model
```

After the loop, `model` holds the model that answered, unless the stop reason was `refusal`, in which case none did.